**Q: Just set up a telemetry destination for our org. Is there a built-in call to try it out from Python?**

There is. The Anthropic Python SDK has a `test` method on its beta telemetry destinations resource: `client.beta.organization.telemetry_destinations.test(destination_id)`. You pass the ID of the destination you want to test, and that is the method's only argument.

```python
# client is your Anthropic Python SDK client
result = client.beta.organization.telemetry_destinations.test(destination_id)
```

The SDK sends POST /v1/organizations/telemetry_destinations/{destination_id}/test. What comes back is a `BetaTelemetryDestinationTestResponse`, which is its own type and differs from the `BetaTelemetryDestination` that `create`, `retrieve` and `update` return on the same resource.